# Interview practice: the PHP SDK and one-value `type` properties

These prompts cover the PHP SDK for Claude API version 2026-10-21 and its beta Managed Agents classes.

**"This line throws 'Unknown named parameter' after the upgrade. Why?"**

```php
ManagedAgentsTextBlock::with(text: 'Hello Claude!', type: Type::TEXT);
```

A good answer: `with()` has no `type` parameter now, so the named argument matches nothing. The corrected call is `ManagedAgentsTextBlock::with(text: 'Hello Claude!');`. A strong candidate adds that positional calls need checking as well, because each argument that used to follow `type` shifts one position earlier.

**"Where does the value come from if nobody passes it?"**

The property is a string with its only possible value as the default. It used to be a single-case enum, such as `Anthropic\Beta\Sessions\Events\ManagedAgentsTextBlock\Type::TEXT`. The new design copies `Anthropic\Messages\TextBlockParam`, and nearly all the classes it touches are Managed Agents classes under `Anthropic\Beta`.

**"Can an enum case still be handed to `withType()`?"**

Not on these classes: it takes the string alone. The `type` argument of `$client->beta->sessions->resources->add()` is string-only too, and since its default is `'file'`, the caller may skip it.

**"So every `type` enum has been removed?"**

No. The change is limited to required properties with a single possible value. The optional `type` of `Anthropic\Beta\Environments\BetaPackages` remains an enum.

**"Should `'type'` also be stripped from array requests?"**

It must stay. Requests written as PHP arrays are unaffected by the upgrade and still require their `'type'` key.